A Premium seat on a Claude Team plan contributes $100 USD to the team's monthly Claude API credits, and a Standard seat contributes $20 USD. These contributions go into a single pooled balance with a ceiling of $500 USD. The seat count is taken at the start of the billing month, and that rule governs the very first credit just as it governs every later one.